**No project has a tag yet: can cost still be reported by tag?**

Yes. A team whose claude.ai projects are all untagged can still see cost by tag for its chats and its Claude Code and Cowork sessions. What it can't skip is an Analytics API key, a tag key and access, the same items that a report by project tag calls for. With those in place, plus a tag that members can add to chats and sessions, an eligible Claude Enterprise organization can request the beta Usage and Cost Analytics API report with chat and session tags.